**What to look at after sending a test request**

The status code of the response, the body of the response and any error messages are things a developer can examine once a test request has gone to the Claude API. Looking at them helps establish whether the request succeeded. This examination is the third step of the Claude API connectivity check, called verifying request success, and it follows creating an API key and making the test request.